Two minutes after hiding the panel, or 15 seconds without a recognized word while it's hidden, is all a recording gets before it ends. Leaving the panel in view raises those numbers to 10 minutes from the start of recording and 60 seconds without recognized words, assuming the connection and microphone are working. For that reason the panel should stay on screen while you speak. These are the recording limits for voice dictation in the Claude Code VS Code extension.